Anthropic's article "Improving frontend design through Skills" (November 12, 2025) opens with an observation about unguided output. An LLM asked to build a landing page without guidance, it says, will almost always conform to three defaults: Inter fonts, purple gradients on white backgrounds and minimal animations. Anthropic argues that this matters for developers building customer-facing products, because the generic aesthetic undermines brand identity and makes AI-generated interfaces immediately recognizable and dismissible.